Mutual TLS with certificate pinning is the Enterprise-tier control for service authentication in Anthropic's guide "Zero Trust for AI agents". Enterprise is the tier the guide says most organizations with significant deployments should target. The control has three parts: certificate validation is required for both the client and the server, the expected certificates are pinned to prevent man-in-the-middle attacks, and certificate transparency monitoring is put in place.